**Why a newly paired Claude Tag can't reach your systems yet**

Right after it arrives in Slack, Claude Tag has no access to your external systems. It is a fresh participant linked to the Claude organization, and it inherits no permissions from the Owner who redeemed the code, the Slack admin who installed the app, or tools that members have connected. Access begins when someone adds connections, Claude Tag's own sign-ins to tools: an Owner, or on an Enterprise plan a Claude Tag admin or channel manager. Pairing alone grants none of it.